Suppose a team runs an MCP server on an internal host and wants Anthropic's back end to reach it while the firewall keeps every inbound port closed. On Claude Platform, the feature for this is MCP tunnels, which carry requests inward over a connection that the private network opens outbound. Availability is limited: tunnels are a research preview, and access is requested through the form at https://claude.com/form/mcp-tunnels. Anyone using Claude Enterprise should follow the separate material on MCP tunnels in Claude Enterprise.